**Inside the custom connector dialog for MCP tunnels**

The custom connector dialog in claude.ai opens from **Organization settings > Connectors** with **Add** or **Add connector**. For a server on a Claude Enterprise MCP tunnel, an Owner works through it in this order:

1. Select the custom connector option, and pick **Web** if a type is requested.
2. Enter the connector URL.
3. Check the name, or enter one.
4. Choose the authentication settings.
5. Click **Add**, with **Tunnel OAuth configuration** left off.

That setting stays off throughout this standard procedure.